**Q: I'm tired of copying URLs and headers into my MCP Inspector CLI commands. Can it work them out itself, ideally from just the vendor's domain name?**

It can take them from a Server Card, the JSON document that describes a remote MCP server's URL, headers and protocol versions. `--server-card <url>` connects to the server the card describes. Give it the card's URL or the MCP endpoint URL; with an endpoint, the CLI tries the reserved `<url>/server-card` location:

```bash
mcp-inspector --cli --server-card https://example.com/mcp --method tools/list
```

Discovering the server from just the vendor's domain isn't available here. Discovery from a domain's AI Catalog isn't offered when connecting from the CLI, because choosing a catalog entry needs the Inspector web client's picker.